Whether translating agents follow the default no-compile rule in a Claude Code migration depends on the target's tooling. With a cheap typechecker such as `tsc` or `go vet`, the team adopts a "cheap-referee" variant, documented in README Step 4 and in §0 of `examples/run1-toml/RULEBOOK.md`. Without one, drafts may fail to compile and agents leave the compiler alone, since it grades all the work in Step 4. Both the default and the pointer to the variant appear in the Claude Code Migration Kit's `templates/RULEBOOK.md`.